Hassan keeps a text file of sentences that he pastes into Claude. The one he uses most, nearly every day and always in a fresh conversation, asks for a code check against the same standards. He suspects there is a better home for it.

Anthropic agrees in its March 5, 2026 guide "Skills explained." Typing the same prompt repeatedly across multiple conversations means it is time to create a Skill, a folder of instructions, scripts and resources that Claude loads when relevant to a task. The guide gives two recurring instructions worth converting: "review this code for security vulnerabilities using OWASP standards" and "format this analysis with executive summary, key findings, and recommendations." The reason is that prompts don't persist across conversations. Moving the instruction into a Skill saves Hassan from re-explaining the procedure each time and, Anthropic says, ensures consistent execution.